**Q: As I understand it, the employment-legal termination-review skill looks up the state rules for each review, and a clean result still isn't a promise we won't be sued. Correct?**

Correct on both points. The termination-review skill in Anthropic's claude-for-legal repository states that it does not give release or jurisdiction rules from memory: "every rule is researched and cited at the time of review." That covers matters such as final-pay timing and the consideration period for a release. The skill also states that it does not guarantee there will be no lawsuit. Its claim is narrower, namely that it "reduces the risk by catching the obvious problems." The plugin describes every output as a draft for attorney review.